**Annotated trace: four requests of a data agent that mixes async tools and the MCP connector**

This trace follows a `claude-opus-5-6` agent on the Claude Messages API. Its custom `export_report` tool is async: the application answered call `toolu_01` earlier with a `tool_result` whose `status` is `"running"`, and it owes a second, late result. Async tools need no beta header of their own.

**Response A, `stop_reason: "pause_turn"`.** The response contains an `mcp_tool_use` block, and no later block in it uses that block's `id` as `tool_use_id`. The MCP connector call therefore has no result yet, and the API will run it on the next request. The application returns the response as the last message and adds no `user` message. The export finishes at this moment, but its result is held until a response arrives that isn't paused.

**Response B, `stop_reason: "tool_use"`.** Claude makes another resultless MCP call and calls the custom tool `build_index`. One `user` message starts the new job as async and delivers the held export result:

```json
{
  "role": "user",
  "content": [
    { "type": "tool_result", "tool_use_id": "toolu_02", "status": "running", "content": "Index build started" },
    { "type": "tool_result", "tool_use_id": "toolu_01", "content": "Export done: 4120 rows" }
  ]
}
```

Had Claude also called the wait tool (its way to idle until a result arrives), the application would have answered that call at once in this same message. Holding it would postpone the MCP call. The user typed a question meanwhile, but it stays queued, because only `tool_result` blocks are allowed while the MCP call is unfinished.

**Response C, `stop_reason: "max_tokens"`.** It again has a resultless MCP block. With a stop reason other than `pause_turn` or `tool_use`, the response is left out of `messages`.

**Response D.** No server tool call, MCP call, or run of Claude's code is unfinished, so the queued question goes into the next `user` message.